When a sales representative leaves an insurance brokerage, her manager has to hand sixty GoHighLevel contacts to a colleague and remove an outdated tag from them. One wrong bulk edit would be tedious to trace, so he wants to see what will change before anything does.

In the Contact Manager for GoHighLevel plugin from MakeBox AI, this is the work of the `change-many-contacts` skill. It adds or removes tags and changes fields such as owner, city or source, for a single contact or for many. The skill shows old and new values first and makes the changes after approval. The manager can ask Claude to switch the owner and drop the tag, read the departing representative's name beside the new one in the comparison, and approve once it looks right.